The Channels tab under Claude's access is the roster for Claude Tag, Claude working in Slack. Every channel Claude Tag has been added to appears there automatically, whether or not it has spent anything. Money is shown elsewhere: the Usage page holds spend by channel and per-channel limits, and the Analytics page shows spend by channel read-only, including promotional-credit usage that the Usage page reports as $0.00.